`GET /v1/compliance/organizations/{organization_id}/security_posture` evaluates every control afresh on each Compliance API request, and the Security posture page does the same on each load. Their figures can therefore differ if a setting changes between the two, or if a setting can be read for one and not for the other. The page's grouping by product cannot be rebuilt from the response: `section` is the only grouping field, the page does not form its groups from sections alone, and counting by `section` produces different rows.